A consultancy builds customer-support bots for clients who reach Claude through different platforms. One engineer is writing a setup checklist with a step for switching off Claude's direct connections to remote tool servers, and she needs to know which clients can follow it.

The step refers to **Allow access to the MCP connector**, an organization setting on the **Capabilities** page of the Claude Console. It controls the MCP connector, the beta feature that links the Messages API to remote Model Context Protocol servers. The setting is available on three platforms only: the Claude API, Claude Platform on AWS, and Claude Models on Google Cloud (Anthropic managed). Microsoft Foundry supports the connector in beta but does not have this setting, so her checklist for Foundry clients leaves the step out.